A high-school English department head requests a tenth-grade lesson on Sojourner Truth's public-domain 1851 speech "Ain't I a Woman?" and wants to know which files to expect besides the plan itself. The English language arts reference of Anthropic's `k12-lesson-plan-creation` skill, in the GitHub repository anthropics/k12-teacher-skills, gives the rule. For grades 3–12 reading and writing lessons, it tells Claude to emit a `student_materials` document, which holds the student pages.

If the anchor text, the text the lesson centers on, is reproduced, Claude is also told to emit a `source_packet` document containing just `from_shared:passage`, the reference that pulls in the registered text. A public-domain speech ships with the package, so both documents apply here. A copyrighted or teacher-supplied text is not reproduced, so the condition for a `source_packet` is not met.